**Comparing the three skills in the Eno.vn plugin**

The Eno.vn plugin lets Claude Code work with eno.vn, a marketplace in Vietnam. Alongside its "Eno Vn" connector, which connects to eno.vn, it includes three skills: chat-and-offers, find-a-rental and sell-on-eno. They differ in what they act on and in who is likely to need them.

| Skill | Acts on | What it does |
|---|---|---|
| chat-and-offers | A person's eno.vn conversations | Reads and answers them; makes, counters or declines offers in VND |
| find-a-rental | Flats, houses and rooms to rent | Finds them and asks the landlord about one |
| sell-on-eno | A shop's items, rentals, services or jobs | Lists and manages them |

The chat-and-offers skill serves either party to a deal, since the conversations it handles may be with buyers or with sellers. Offers are in VND, the Vietnamese dong. It is meant for moments such as a person asking what is waiting in their chats or wanting a reply sent.

The find-a-rental skill is for someone who wants a place to rent. Its reach is national: Ho Chi Minh City, Hanoi, Da Nang and the rest of Vietnam.

The sell-on-eno skill has the longest list of actions. It creates listings that go live, fixes refusals, marks items sold, imports or syncs a catalogue, and reads views and leads.

Rentals appear in two of the skills, from opposite directions. A person looking for a room uses find-a-rental, whereas a shop offering a room lists it with sell-on-eno.